**Finding the Java exception for a Claude API status code**

An invalid or missing API key gives HTTP 401, which the Claude API Java SDK throws as `UnauthorizedException`. Status 400 is `BadRequestException`, 403 is `PermissionDeniedException`, 404 is `NotFoundException` and 422 is `UnprocessableEntityException`. Rate limiting (429) surfaces as `RateLimitException`, and statuses from 500 upward surface as `InternalServerException`. Network trouble is reported through `AnthropicIoException`, spelled with a lowercase "o" in `Io`. A general handler catches the base class `AnthropicServiceException`. All of these are imported from `com.anthropic.errors`.